**Owner edits in the inbox-manager skill**

The inbox-manager skill in Anthropic's Small Business plugin tells Claude that "Every edit is data." When the owner changes a draft, Claude asks what the change was about if it is not obvious, then appends it to the shared voice profile, the record of the owner's voice used across skills. The aim is that a correction made once is never needed twice. According to the skill's reply-drafting reference, this skill produces more owner edits than any other in the plugin. A sample entry:

```
Updated: 2026-08-02 — cut "Sorry for the slow reply" from routine answers.
         Ray: "I wasn't slow, don't say I was."
```